A user who asks for a deal flow digest should receive both the slide and a 2–3 sentence recap. The recap gives the number of funding rounds and the total raised across the sectors, names the one most notable deal along with its valuation, and warns of worrying patterns like down rounds or valuation compression. The finished `.pptx` is first copied into `/mnt/user-data/outputs/` and shared through `present_files`. This handoff is Step 9, "Present Results," of funding-digest, a skill in the partner-built S&P Global plugin in the anthropics/financial-services repository.